An old wiki note at a freight-quoting startup says that carrying reasoning from one Claude model to another works "only on some clouds." Because of it, their Amazon Bedrock build discards earlier reasoning whenever a quote conversation changes models.

The note is out of date. Model switches under preserved thinking work the same way on every platform. If one Claude model reads another's `thinking` blocks, it reads them on every platform that offers both models, Amazon Bedrock and Microsoft Foundry included.

The question to ask is about the model pair. Claude Fable 5.1 reads thinking produced by Claude Opus 5, so where a platform offers both, the startup can replay those blocks after the switch and delete the Bedrock-only stripping code. One limit remains in force: preserved thinking also has account rules, and they still apply on top of the model rule.